**Seeing the approach before the work starts**

A user who wants to look over how a folder of audit documents will be organized, ahead of the work itself, can arrange this with one addition to the prompt. The addition tells Claude to present its plan and to wait for the user's OK before going ahead. This prompt instruction is how an approach gets reviewed first in Claude Cowork in the Claude desktop app.